**Work items fail on my self-hosted worker, but only for sessions that have memory stores attached. The log says `the work item carried no sessions token`. I expected it to carry on without memory.**

Failing is the designed behavior. While memory support is enabled on a Claude Managed Agents `EnvironmentWorker`, a work item that arrives without its per-session `secret`, for a session with stores attached, fails instead of running memory-less. The worker needs that secret to authenticate the store download. In Go the error is `ErrSessionMemoryNoToken`.

Either your spawn script didn't forward the secret, or memory on self-hosted sandboxes isn't enabled for your organization. Forward `ANTHROPIC_WORK_SECRET` into the sandbox; with `ant beta:worker poll --on-work`, read it from the work-item JSON on stdin. If a worker that polls and runs in one process still logs this, contact support.